# Decision Guide: Which Listener Tool Fits the Job in the Email-Agent Demo

A listener in the TypeScript email-agent demo (`anthropics/claude-agent-sdk-demos`) handles an email event using a `ListenerContext` and returns a `ListenerResult`. The choices below follow the demo's UI State and Components Specification, where `uiState` and `components` are the proposed additions and the remaining members already exist.

**To change the email itself,** use the mail methods. Archive it with `archiveEmail`, add or remove its star with `starEmail` or `unstarEmail`, and set its read status with `markAsRead` or `markAsUnread`, passing the `emailId` string each time. For labels, call `addLabel(emailId, label)` or `removeLabel(emailId, label)`. Await these calls, because each returns `Promise<void>` with no value to inspect.

**To understand what an email says,** call `callAgent(options: AgentOptions)`. It returns a `Promise<StructuredOutput>`, which suits pulling fields such as an amount or a category out of free text.

**To remember something beyond this email,** use `uiState`, the persistent store addressed by state ID. Read with `get<T>(stateId: string): Promise<T | null>` and handle the null case. Write with `set<T>(stateId: string, data: T): Promise<void>`.

```typescript
const state = await context.uiState.get<FinancialDashboardState>('financial_dashboard');
if (state) {
  context.notify(`${state.expenses.length} expenses tracked`);
}
```

**To send a short message,** call `notify(message)`, as above. Its return type is plain `void`, not a promise.

**To show the user something visual,** add the optional `components?: ComponentInstance[]` field to the returned result. Each instance has an `instanceId`, a `componentId` and a `stateId`, which tie a React component to stored state. The other result fields keep their existing shape.